**`ContentBlock` in `Anthropic.Models.Beta.Messages` (C# SDK 13.1.0)**

`ContentBlock` is a helper union that appears in the beta messages namespace under its plain name, like the helper union `Tool` and the types `Speed`, `Display` and `Effort`. Its name can mislead, because it is not the type of the blocks in a beta Claude API response. Those blocks are `BetaContentBlock` values. This naming holds for Anthropic package 13.1.0.

```csharp
using Anthropic.Models.Beta.Messages;

foreach (BetaContentBlock block in resp.Content)   // not ContentBlock
{
}
```